# Threat model: who can see an `environment_variable` secret in Claude Managed Agents?

An agent in a cloud sandbox calls a shipping service with `curl` from the `bash` tool. The service key is stored in a vault, Anthropic's managed credential store, as an `environment_variable` credential. That type suits any CLI, SDK or direct `curl` call that authenticates through an environment variable. This review considers each party that might obtain the key.

**Code in the sandbox.** Printing the variable reveals only an opaque placeholder. The real value is substituted at egress, meaning after the request has left the sandbox, and only on requests to the credential's allowed hosts.

**A caller of the API.** Fetching the credential does not return the key. `secret_value` is write-only, as are `token`, `access_token`, `refresh_token` and `client_secret`, and API responses omit all five.

**An allowed host.** This is the remaining exposure. Responses reach the sandbox unredacted, so an endpoint that repeats the request headers in its reply would deliver the real key to code running there. Put only hosts you trust on the allowed list.

The design also has to meet two preconditions before this protection is usable:

1. The client must send the secret verbatim, in the request headers or body. Substitution never touches the URL path, so a service that embeds its secret there needs header-based auth instead.
2. The sandbox must not be self-hosted, because `environment_variable` credentials are not yet supported there. In that case register a custom tool: your orchestrator, which already holds the key, makes the call and returns a `user.custom_tool_result` event.